**Using Claude to write and test its own Agent Skills**

Because Claude models are able both to author good instructions for agents and to spot the information an agent requires, Claude itself belongs in the Agent Skill authoring process. A developer shapes and polishes the Skill's `SKILL.md` content with one instance, then loads the Skill into other, fresh instances that try it on real work. The authoring instance is called Claude A, and an instance doing the testing is called Claude B.